**What comes back after I update a workspace member's role?**

*I'd like to log the result of each role change. Does the Claude API send anything useful back, or just an empty success status?*

You get an object, not an empty response. The Claude API's Update Workspace Member endpoint (`POST /v1/organizations/workspaces/{workspace_id}/members/{user_id}`) returns a `WorkspaceMember` object. Here is an example 200 response to a request that set `workspace_role` to `"workspace_admin"`:

```json
{
  "type": "workspace_member",
  "user_id": "user_01WxYzAbCdEfGhJkMnPqRsTu",
  "workspace_id": "wrkspc_01AbCdEfGhJkLmNpQrStUvWx",
  "workspace_role": "workspace_admin"
}
```

In this example, `type` is `"workspace_member"`, and the other three fields show the user, the workspace and the role, which gives your log a record of who was changed, where, and to what.